Setting up a pilot laptop by hand for Claude for Government, help desk lead Elena Voss wanted fewer confirmation prompts for her testers. A switch appeared in Claude Desktop's configuration window as soon as she filled in **Bootstrap config URL**, and it looked like the shortcut she wanted.

That switch is **Trust bootstrap-delivered settings**, stored as the `trustBootstrapDelivery` key, and it should stay off. When it is on, Claude Desktop accepts without asking whatever the Claude for Government host sends, and that includes connectors and helper scripts that run on the device. The app grants this same level of trust when the bootstrap address arrives through machine-wide device management.

If Elena ever decides to turn it on anyway, she should first verify that the bootstrap address is on her agency's Claude for Government host.